Each Claude model keeps a separate prompt cache, so resending a refused conversation to a different model normally means paying cache write prices for it again. On Microsoft Foundry (hosted on Azure), a Messages API beta lets the retry pay the read price for the part that the first model read from its cache. The models covered on that platform are Claude Sonnet 5.5, Claude Sonnet 5.6, Claude Opus 5 and Claude Opus 5.5. The beta is called fallback credit.